**Design note: the two lifecycles inside ActionsManager**

`ActionsManager`, in `ccsdk/actions-manager.ts` of the email-agent demo (anthropics/claude-agent-sdk-demos, Actions Specification v2), is the TypeScript class that loads action templates, keeps the instances that the agent creates, runs them and logs the runs. Templates are the reusable `config` and `handler` pairs, and instances are specific actions with parameters. Each kind has its own in-memory Map, and each Map changes for different reasons.

**Templates follow the file system.** The `templates` Map goes from template ID to `{ config, handler }`. `watchTemplates(onChange)` keeps it current by using `watch` from `fs/promises` on the actions directory:

```typescript
for await (const event of watcher) {
  if (event.filename?.endsWith(".ts")) {
    const templates = await this.loadAllTemplates();
    onChange(templates);
  }
}
```

The reload is total. An event of any type on one `.ts` file reloads every template, and the callback receives the whole new list. Inside `loadTemplate()`, each module is brought in by a dynamic import whose path ends in a timestamp query:

```typescript
const module = await import(`${filePath}?t=${Date.now()}`);
```

**Instances follow the conversation.** The `instances` Map goes from instance ID to `ActionInstance`. A template reload doesn't touch it, and executing an instance doesn't remove it. Cleanup is left to the optional `pruneInstances(maxAge = 3600000)`, which compares each instance's `createdAt` with the current time and deletes those older than `maxAge` milliseconds, one hour unless another value is given. The cost of pruning is that an old action stops working: executing a pruned instance returns `Action instance not found`.